Two credentials in one Claude Tag Bundle can't share an identical set of hosts and path prefixes when the existing one is editable through the API, and reordering the entries doesn't get around that. The rule is stricter against a read-only credential, meaning one with `read_only` set to `true`: sharing a single covered host is a conflict even when the paths differ. An add or update that would create either situation returns `409`. The Claude Tag API is a beta restricted to Claude Enterprise organizations.